A product lead has three recurring chores: weekly numbers from a dashboard, prep for tomorrow's meetings, and a competitor comparison for the strategy review. Anthropic lists each as an example use of Claude in Chrome.

For metrics, Claude navigates the analytics dashboard, extracts the numbers and compiles them into a summary, with no exports or manual copying. For meetings, Claude reads the calendar, pulls context from email threads, flags which meetings need preparation and books rooms if they are missing; Anthropic suggests running this every evening. For competitors, Claude in Chrome visits their sites and pulls pricing, features and positioning, and Claude Cowork compiles the material into a formatted PowerPoint deck.